A back-end engineer is asked to build a relay for a ferry-timetable assistant on watchOS 27, so that the app ships no key. She doesn't write Swift and wants to know what kind of traffic will arrive, suspecting some Apple-specific format.

The app uses Claude for Foundation Models, the beta Swift package that exposes Claude through Apple's Foundation Models framework. Underneath it is the Messages API, which the Claude API reference documents, so that reference is what she should read. With the `.proxied` authentication mode, her relay receives standard Messages API requests. It attaches a Workload Identity Federation access token or a Developer API key as `Authorization: Bearer <credential>` and forwards them to `https://api.anthropic.com`. The package is not a general-purpose Messages API client: it surfaces only the capabilities that Apple's provider protocol can express.